Kane CLI Agent Tests, a Claude marketplace plugin that gives a coding agent testing skills, is described in its listing as "Local by default, no account needed." The listing treats real-browser runs with Kane CLI as an optional extra. Those runs are not active from the start: they stay off until the user allows them.